**Questions and answers: getting Claude for Excel running and pointing it at a broken cell**

**Which Claude plans include Claude for Excel?**
All paid plans include it.

**Where is it installed from?**
The install comes from Microsoft AppSource. Look for the listing named Claude for Microsoft 365.

**What is the keyboard shortcut for opening it?**
That depends on the platform. Windows users press Ctrl+Alt+C, and Mac users press Ctrl+Option+C. Claude appears as a sidebar.

**How should a question about a formula error be phrased?**
Plain language works. The prompt in the Claude Academy HR headcount planning tutorial names the error, the cell and the tab, and then asks for both the cause and a fix:

```
There's a #REF! error in cell E15 on the Headcount tab. What's causing it and can you fix it?
```

`#REF!` is the error that Excel shows for a broken cell reference.

**What did Claude find in that example?**
The cause turned out to be a deleted cell reference. To determine what value belonged there, Claude analyzed the pattern in the nearby cells.

**Does Claude settle the fix alone?**
No. It describes the root cause and shows the options, and the user decides. For E15 on the Headcount tab, Claude offered 0, 1 or a custom value.

**Can a change be reversed?**
Undo (Cmd+Z or Ctrl+Z) reverses most actions. You can also ask Claude to explain its reasoning before it changes anything.